While tidying records, an operations assistant at a wealth management firm comes across a prep document for Jordan and Casey Miller, complete with account balances and open tasks. He can't find the couple in the firm's client database and wonders whether to add them and their to-do items.

He should not. The document is the Miller demo, `skills/onboarding/references/miller-demo.md`, which belongs to the onboarding skill of Anthropic's Claude for Financial Advisors plugin. Its opening notice marks the Millers as a fictional sample client and says that every name, figure and date is illustrative and drawn from no system. It adds: "Nothing here was pulled from, or should ever be written to, any connected tool." The $2.41M in assets and the open umbrella policy quote exist only to illustrate the output of the `/pre-meeting` skill.